**Resumption token expiry is counted per response**

A resumption token from a Claude Message Batch lasts 24 hours, measured from the completion of the response that produced it and not from the end of the batch. Part of that time can be gone when results become available, and the token can expire soon after the batch ends. With Resumable Messages (beta), send it back in a new batch as soon as the results are in hand. Validity is required only at the moment the new batch is created.